Right after updating, a backend team on Google Cloud's Agent Platform saw Claude Code sit silently on some prompts and error out on others. Their project had quota for the models they had been using and for nothing newer.

Claude Code 2.1.354 (December 21, 2026) changed Opus and Sonnet to version 5.6 on Google Cloud's Agent Platform and in most Amazon Bedrock regions. Without quota for Opus 5.6 and Sonnet 5.6, requests there fail or hang. The remedy is to set two environment variables, `ANTHROPIC_DEFAULT_OPUS_MODEL` and `ANTHROPIC_DEFAULT_SONNET_MODEL`, to models that the team has quota for.

Three other providers were handled differently in that release. Claude Platform on AWS, Claude Models on Google Cloud (Anthropic managed) and Amazon Bedrock (Mantle) were changed to switch to an older Opus or Sonnet when the account lacks the new one.